**Testing Claude features without hardware on hand**

*My test iPhone is out for repair. Can I keep working on our Claude integration in the meantime? Production uses App Attest.*

You can, but not with App Attest. It can't run in Apple's Simulator or on hardware without a Secure Enclave. In Claude for Foundation Models (the Swift package, in beta for OS 27), change the `auth:` argument to suit where the app runs:

```swift
// Simulator iteration
ClaudeLanguageModel(name: .sonnet5, auth: .apiKey("YOUR_API_KEY"))

// Physical device
ClaudeLanguageModel(name: .sonnet5, auth: .appAttest(clientID: "clid_..."))
```

The key for the first line is a Developer API key scoped to one workspace. Treat `.apiKey` as development-only and remove it before release, since anyone can extract a key from a shipped app and make requests billed to your account.